Months after configuring Claude in Office to use her company's own cloud, a desktop support engineer wants the newest version of the admin tooling. She wonders whether she must go through the whole wizard a second time.

Not necessarily. The claude-for-msft-365-install plugin, from Anthropic's anthropics/financial-services repository, is updated with one command:

```bash
claude plugin update claude-for-msft-365-install@claude-for-financial-services
```

That pulls the latest version, but the update is applied only after she restarts the session. The setup wizard, `/claude-for-msft-365-install:setup`, is a separate matter. She re-runs it only if she needs to regenerate the manifest, the XML file for the Claude Office add-in, with new options. If her options are unchanged, the update command and a restart are the whole job.